**Rollout questions and answers: Claude for Google Workspace**

These are questions a team might raise before adopting Claude for Google Workspace, the Claude sidebar for Google Docs, Sheets, and Slides, which is in beta for Pro, Max, Ultra, Team, and Enterprise plans.

**Can we give it to one department only?**
Yes. A Google Workspace super administrator opens the Claude listing in the Marketplace, clicks "Admin install" and "Continue," and picks "Certain groups or organizational units" instead of "Everyone at your organization." The admin then reviews the data access and terms, ticks the agreement box, and clicks "Finish."

**Do those employees have to install anything?**
No. Once they reload their open files, Claude is listed under Extensions.

**Can a user permanently approve Claude adding links?**
No. Adding a link, inserting an image from a web address, and removing anyone's access always make Claude stop and ask, whichever editing mode is selected in the sidebar. Those prompts are labeled "Security review," and "always allow" is not offered for them.

**Our writers want to vet each wording change. Is that possible?**
In Google Docs it is. A writer can prompt Claude to present text changes as cards and then accept or reject them one by one, in a manner similar to suggestions.

**How do we withdraw it later?**
An admin opens the Google Admin console and follows Apps, Google Workspace Marketplace apps, Apps list. There the admin selects "Claude" and clicks "Uninstall app." Users lose the extension the next time they reload a file.